# How the supervisor's environment affects Claude Code background sessions

Agent view, a research preview in Claude Code opened with `claude agents`, manages background sessions: full conversations that keep running with no terminal attached. A process called the supervisor starts and restarts them. Two error messages can depend on which shell launched that supervisor.

The first is `Not logged in`, shown on a background session while interactive sessions authenticate without trouble. Begin by confirming that you have run `/login` or configured an API key. After that, replace the supervisor and restart the session:

```bash
claude daemon stop --any --keep-workers
claude agents          # within about a minute of the stop
claude respawn <id>
```

The `--keep-workers` flag keeps background sessions running through the restart. Once the session has respawned, resend your message. People who authenticate through an environment variable such as `CLAUDE_CODE_OAUTH_TOKEN` have one extra condition to meet: `claude agents` must run in a shell where that variable is set.

The second message is `No LLM gateway`, which means the session lacks your gateway's `ANTHROPIC_BASE_URL` and its requests fail. When the gateway comes from variables exported in your terminal, open a terminal that has them exported, `cd` into the folder named in the message, and run the `claude respawn <id>` command that the message gives. This delivers the gateway only if the supervisor was itself launched from a shell exporting the same gateway. If it was launched from some other shell, restart the supervisor from the terminal where you ran the respawn, then repeat the respawn command.